An engineering manager, Claire, receives a tidy summary of recent repository issues from her team's Claude Agent SDK agent and is about to forward it. Then she spots `needs-auth` next to the GitHub server in the debug log.

She should hold the email. The agent gets issue data through an MCP (Model Context Protocol) server, and when that server is unavailable the agent can fall back to built-in tools. A finished answer therefore doesn't show that the server was used. If a server's status is `failed` or `needs-auth`, the error needs checking before the result is trusted. `needs-auth` means Claude Code found no sign-in it can use, which is fixed by passing a token in `headers` or signing in from an interactive Claude Code session on the same machine before the run.